**I removed all my LLM gateway settings from Claude Code, and now it wants me to log in over and over. Is the gateway still interfering somehow?**

Probably not. When Claude Code keeps prompting for a login after the gateway configuration has been taken out, the usual culprit is credential storage, and the gateway (the proxy your organization runs between Claude Code and the model provider) typically isn't involved. Treat it as an authentication error and troubleshoot it that way.

If you want to confirm that Claude Code is no longer pointed at the gateway, run `/status` once you're in a session. The `Anthropic base URL` line on the **Status** tab appears only when a gateway address is set.